Accepting one request does not settle the protocol version for the next one when client and server speak Model Context Protocol (MCP) revision `2026-07-28`. Each request brings its own version declaration and is judged by the server separately. A developer looking for an opening exchange in which both sides agree on a version will find none, because this revision uses per-request version declaration in place of a negotiation handshake.